Browsing data, starting a bioinformatics workflow and monitoring its execution are three tasks that a Latch user can handle from Claude. They become available when Latch is connected to Claude, and the piece that makes this connection is called the Latch MCP. The Claude marketplace offers it through a plugin listing named LatchBio, which states these three capabilities in its description.